After setup, a plant learns in ordinary language which items are configured, what its live connectors provide for it specifically, and what each document dropped in Step 2 contributed, one line per file. Rate values stay out; a commercial rate is described only by its state, its giver and its date. A closing line tells the plant that paused RFQs, supplier quotes and dashboard links will go on a private Open work page the first time one is needed. Anthropic's Claude for Manufacturing plugin delivers this as the setup summary of its `onboarding` skill.